**Q: Parcha was selling to big institutions, so how did it end up with something aimed directly at individual analysts? Where did that idea come from?**

It came from the company's own internal use of the tool. Anthropic's customer case study explains that Parcha's enterprise compliance solution required lengthy sales cycles, deep integrations and custom implementations for each institution. Parcha's team then started using the Claude Agent SDK for its own engineering workflows and realized that the same agentic framework could power customer-facing compliance workflows that reach analysts directly. Parcha went on to develop a fully agentic open-source intelligence research product with the Agent SDK in two weeks.